# How to build a timeline for a self-hosted Claude Code runner pool

The Compliance API activity feed lets you trace one self-hosted runner pool from creation to deletion. Pools are identified by `runner_pool_id`, which looks like "ccpool_01HX...".

1. **Query by type.** Call `GET /v1/compliance/activities` with the `activity_types[]` filter, and keep paging until `has_more` is `false`:

   ```
   GET /v1/compliance/activities?activity_types[]=claude_code_runner_pool_created
   ```

2. **Find the start.** The `claude_code_runner_pool_created` activity marks the pool's creation. It gives the `runner_pool_id` and the `display_name` the pool was created with.

3. **Recognize the automatic key.** Creating a pool automatically mints a registration key, the key runners present to join. It shows up as a `claude_code_runner_pool_secret_minted` activity whose `label` is "Initial key". The optional `label` field holds the label a key was minted with.

4. **Add forced runner removals.** Each `claude_code_runner_deleted` activity means a self-hosted runner was forcibly removed from its pool. It names the runner in `runner_id` (for example "ccrunner_01HX..."). The `runner_pool_id` field is optional on this type, so your code should handle an entry without it. Sessions assigned to the removed runner went back to the pool queue, with one exception: a session that had already been requeued repeatedly was marked stuck instead of being requeued again.

5. **Find the end.** The `claude_code_runner_pool_deleted` activity records the deletion and carries `runner_pool_id`. Its optional `display_name` is the name at deletion time.

Match the entries on `runner_pool_id` and not on `display_name`. The creation activity reports the name at creation, while the deletion activity reports the name at deletion and may omit it.